Samuel, a junior developer on a science-museum kiosk project, has a visitor's question stored as a plain string: "What is quantum computing?" He has been trying to hand that string to Claude as it is, and he also doesn't know where in the reply to look for the answer.

The Anthropic API wraps text in messages in both directions. On the way in, his server places the input text inside a "user" message and then places that message in a list of messages. That list is the messages field, one of the four fields that every request needs, along with the API key, the model name and max tokens.

On the way back, the output text arrives in an "assistant" message. Samuel's server reads the text from that message and forwards it to the kiosk screen.